`aws bedrock put-trusted-access-program-account-enrollment` opts an AWS account in to zero data retention (ZDR) for your end customers on Amazon Bedrock. Before running it, confirm that the status is `eligible`:

```bash
aws bedrock get-trusted-access-program \
  --program-identifier anthropic-zdr-platform \
  --region us-east-1
```

Then opt in:

```bash
aws bedrock put-trusted-access-program-account-enrollment \
  --program-identifier anthropic-zdr-platform \
  --opt-in enabled \
  --region us-east-1
```

A status of `enabled` shows that the account is opted in. The console equivalent is the **Opt in** button on the program's card under **Trusted access programs**, shown once Anthropic approves the account, followed by a second **Opt in** click to confirm.